**Q: Which Bedrock memory store calls in the Go SDK give me the store object back? I want to write one function that handles the result.**

Four methods on the beta resource `client.Beta.Bedrock.MemoryStores` in the Anthropic Go SDK return `*anthropic.BetaManagedAgentsBedrockMemoryStore`, each with an `error`:

- `New` sends POST /v1/memory_stores.
- `Get` sends GET /v1/memory_stores/{memory_store_id}.
- `Update` sends POST /v1/memory_stores/{memory_store_id}.
- `Archive` sends POST /v1/memory_stores/{memory_store_id}/archive.

One handler can accept the result of all four. `List` and `Delete` return other types, so keep them out of that function.

```go
// newParams is an anthropic.BetaBedrockMemoryStoreNewParams
store, err := client.Beta.Bedrock.MemoryStores.New(ctx, newParams)

// body is an anthropic.BetaBedrockMemoryStoreArchiveParams
store, err = client.Beta.Bedrock.MemoryStores.Archive(ctx, memoryStoreID, body)
```